**Repeatable flags in the `ant` CLI**

`--tool`, `--event` and `--message` are repeatable flags in Anthropic's `ant` CLI for the Claude API. Each occurrence appends one element to the array field it stands for. The command below creates a Managed Agent (beta) with two tools: the `agent_toolset_20260401` toolset and a custom tool named `search_docs`.

```sh
ant beta:agents create \
  --name "Research Agent" \
  --model '{id: claude-opus-5-6}' \
  --tool '{type: agent_toolset_20260401, default_config: {permission_policy: {type: auto}}, configs: [{name: web_fetch, enabled: true}, {name: web_search, enabled: true}]}' \
  --tool '{type: custom, name: search_docs, description: Search the docs, input_schema: {type: object, properties: {query: {type: string}}}}'
```